The settings screen of a pharmacy-leaflet simplifier has a "Granted permissions" row that prints what the token response reports. A customer approved billing to their Claude organization, yet the row reads `workspace:inference`, and the developer suspects that the wrong thing was approved.

Nothing went wrong. For a `billing:attribution` connection in Claude Platform OAuth, which is in beta and may change, the `scope` field of a token response is always `workspace:inference`. It doesn't echo the scope that the app asked for, either at the code exchange or at a refresh. To show what was requested, the screen should use the app's own record of the authorization request.

The returned value shouldn't be copied into renewals either. A refresh of a billing connection must not send a `scope` parameter at all, and the token endpoint answers one that does with `invalid_scope`.